**`client.Beta.Messages.New` with an MCP server: complete Go call**

This `client.Beta.Messages.New` call uses the Claude API's MCP connector (beta) from the Anthropic Go SDK with `claude-opus-5-6`. It sets the beta constant, defines one server, and attaches a toolset in which every tool is disabled by default except `search_tickets`. All parameter types come from the beta namespace.

```go
response, err := client.Beta.Messages.New(ctx, anthropic.BetaMessageNewParams{
    Model:     "claude-opus-5-6",
    MaxTokens: 16000,
    Betas:     []anthropic.AnthropicBeta{anthropic.AnthropicBetaMCPClient2025_11_20},
    MCPServers: []anthropic.BetaRequestMCPServerURLDefinitionParam{
        {URL: "https://mcp.example.com/mcp", Name: "my-server"},
    },
    Tools: []anthropic.BetaToolUnionParam{
        {OfMCPToolset: &anthropic.BetaMCPToolsetParam{
            MCPServerName: "my-server",
            DefaultConfig: anthropic.BetaMCPToolDefaultConfigParam{Enabled: anthropic.Bool(false)},
            Configs:       map[string]anthropic.BetaMCPToolConfigParam{"search_tickets": {Enabled: anthropic.Bool(true)}},
        }},
    },
    Messages: []anthropic.BetaMessageParam{
        anthropic.NewBetaUserMessage(anthropic.NewBetaTextBlock("List my open tickets")),
    },
})
```